In a customer-support chat backend written in Rust, each streamed reply from Claude is shown live and then saved to the ticket history. The developer has been gluing text fragments into a `String` by hand to reconstruct the reply. The Claude API Rust SDK can do this assembly itself. Calling `accumulate()` on a streaming request makes the stream also build the final message while events pass through. Placement matters: `accumulate()` goes before `.await`, chained directly onto `create_stream(params)`.

```rust
let mut stream = client.messages().create_stream(params).accumulate().await?;
while let Some(event) = stream.try_next().await? {
    if let Some(text) = event.text_delta() {
        print!("{text}");
    }
}
let message = stream.final_message().await?;
```

The loop still receives events for live display, and `final_message()` hands back the complete message afterward, so the hand-written concatenation can be removed.